Debugging code in a tax-deadline reminder tool works with Claude's HTTP response before it is parsed, and several functions carry type hints for that response object. The maintainer wants to find all of it before upgrading the `anthropic` Python SDK from 0.x to 1.x.

This is raw-response handling, and three search strings cover it:

```bash
rg -n -F -e "with_raw_response" -e "LegacyAPIResponse" -e "_legacy_response"
```

The strings find different things. `with_raw_response` locates the call sites that ask the SDK for a raw response. `LegacyAPIResponse` and `_legacy_response` locate annotations or imports of a class that 1.x removed, which may sit in files holding no such call at all.

Once 1.x is installed, output from the type checkers `pyright` or `mypy` is a good cross-check for the resulting list, because they flag nearly all of the required edits.